# A member's guide to finding plugins and projects in Claude Cowork

Members of Claude Team and Enterprise organizations meet Claude Cowork on desktop, web, and mobile, depending on what the organization has enabled. Plugins and projects follow different rules about where they appear.

Plugins are part of Cowork. The admin toggle that enables Cowork also controls them, and there is no second setting for plugin access within Cowork. What owners can shape is the selection. They can build plugin marketplaces that distribute curated plugins, and those choices determine the plugins that users see and use in chat, in Cowork, and in Claude Code. The Claude Code part holds for users who sign in to Claude Code with their Claude account.

A member looking for an optional plugin should open the **Discover** tab, where plugins marked **Available to install** are listed for members to add on their own. A plugin marked **Not available** is hidden from members. Owners find that preference useful when staging a plugin or deprecating one.

Projects are workspaces for organizing Cowork tasks, and they are available wherever a member uses Cowork. The restriction to remember concerns local folders: when a project is tied to one, it supports Cowork sessions only on desktop.

Storage depends on where the session runs. Local sessions run on the user's own computer, and their project data is stored there. Sessions in the cloud run on Anthropic's infrastructure, and their projects are saved with the member's Claude account.